Elena's phone buzzes with a Claude Code permission prompt while she is looking at the same prompt on her laptop. She wants those alerts during a coffee break, not at her desk, and has been muting the phone by hand.

The alerts are Remote Control mobile push notifications. `CLAUDE_CLIENT_PRESENCE_FILE`, available in Claude Code v2.1.181 or later, takes the path to a file that signals she is present. An external tool, such as a screen-lock listener, creates the file when she unlocks her screen and deletes it when she locks it.

```json
{
  "env": {
    "CLAUDE_CLIENT_PRESENCE_FILE": "/home/elena/.at-desk"
  }
}
```

The path is absolute because settings files don't expand `~` or `$HOME`. While the file exists, Claude Code skips the push notifications for permission prompts and questions. Server mode is the exception: they aren't skipped there.